Personal and project Skills are the two placements for custom Agent Skills in Claude Code, and each has its own folder:

```text
~/.claude/skills/    personal
.claude/skills/      project
```

In both cases the Skill itself is a directory that contains a `SKILL.md` file, which holds the Skill's name, description and instructions. Claude Code finds Skills in either location and uses them automatically, with no API upload.